**Q: I'm adding MCP support to my app. Will prompts fire automatically when the conversation seems to match one, and is there a required UI for them?**

No on both counts. In the Model Context Protocol (MCP), prompts are reusable instruction templates that a server offers, and they are user-controlled. A prompt runs only when the user explicitly invokes it, so your app shouldn't treat it as something that triggers on its own. Tools work differently, since the model decides when to call those.

As for the interface, the protocol doesn't fix one. You are free to design whatever way of finding and invoking prompts feels natural in your application, as long as the user is the one who starts them.